**I want staff to edit files in their own folder with Claude but only look things up in our shared reference folder. What's the Claude Desktop 3P config?**

Use two entries in `allowedWorkspaceFolders`, the managed setting in Claude Desktop on third-party (3P) that lists the folders users may attach:

```json
[{"path": "~/Documents/Claude"}, {"path": "/Volumes/Shared/Reference", "mode": "ro"}]
```

The first entry has no `mode`, so it takes the default `rw`, and `~` expands to each user's home directory. The second sets `ro`, which lets users consult the shared reference folder without changing it. That protection covers tasks in the Claude tab. In Code sessions other than SSH remote sessions, `ro` applies to Claude's file tools only and isn't enforced for shell commands.